When one particular resource of a session has to be retrieved through the Claude API beta, the request carries two identifiers in its path, the session ID and the resource ID:

```
GET /v1/sessions/{session_id}/resources/{resource_id}
```

Removing that resource takes the same two identifiers with a different HTTP method:

```
DELETE /v1/sessions/{session_id}/resources/{resource_id}
```

The retrieval call is named Get Session Resource, and the removal call is named Delete Session Resource.